A FUSE mount is how cloud sandboxes in Claude Managed Agents expose a memory store (public beta, text documents that persist across sessions): a live mount at `/mnt/memory/<store-name>/`. A `self_hosted` environment uses the identical path with a different mechanism. There the SDK worker downloads the store as a local copy and reconciles it with the store on an interval. Writes reach other sessions only after a sync, and any conflict between the local copy and the store resolves in favor of the store.